Who owes the business money, and which bills are coming due? A user can get both answers in Claude, along with analysis of profitability, cash flow and the health of the balance sheet. These views of a company's financial data come from the Intuit QuickBooks Plugin, listed in the Claude marketplace on claude.com.